**Need Claude Cowork to find hardcoded values and bad component names. Is anything prebuilt?**

Use the `/design-system` command from the Design plugin for Claude Cowork. It comes already structured to audit components for three things: naming, token use and hardcoded values. You don't have to design that audit yourself before running it.

```
/design-system
```

Auditing is one of three jobs that the command handles. It can also document a design system or extend one. You add the Design plugin first to get the command, and if an admin manages plugins where you work, the plugin may not be available yet.